Suppose you answer a waiting session's question and the message never arrives, because the send failed or the background service could not be reached. In releases before Claude Code v2.1.208, text lost during a service outage was thrown away. Starting with that version it was kept and submitted as the next prompt once the session's process came back up. This applies to replies sent to background sessions in agent view, a research-preview feature opened with `claude agents`.